**Q: I'm fairly new to these agent products. Am I right that Cosmos by Harness runs on Claude? And what do its agents know about my company's software?**

You are right. Claude powers the agents in Cosmos by Harness, the software factory platform listed in the Claude Marketplace. As for what they draw on, the listing says the agents are grounded in three things that belong to the customer: your own codebase, your tickets, and your software delivery knowledge. Claude is the model behind the agents, and those three kinds of material are the context for the engineering work they take from ticket to production.